**Why a stored token needs its prefix on the self-hosted Agent Proxy**

Apart from dropping trailing newlines, Claude Code's self-hosted Agent Proxy uses a secret value just as you saved it. If you save only the bare token for an API that expects `Bearer ` in front, the header value lacks that prefix. Every credential type has its own required format, and the stored value has to match it. The type whose value is the complete header text, for example `Bearer ` and then the token, is the bearer credential.